**Q: I'm an owner setting up Claude Tag for several Slack channels, some with guests. Do I have to add each channel first and sort out guest handling afterward?**

No, you can choose it while adding. In the Claude Code 2.1.274 release (September 17, 2026), Claude Tag added a Guests setting to two forms in its admin settings: Add channel and Add workspace. Owners can pick the guest option up front, in the same form.

The Guests setting offers four choices:

- Inherit
- Allow
- Channel only
- Restrict

Because the setting was added to both forms, you can make the choice when adding an individual channel as well as when adding a workspace.